# Worked example: from Member to Maintainer in MCP

Priya is a Member of the Model Context Protocol (MCP) project, the contributor role with GitHub organization membership and triage rights. She wants to lead a working group and later to maintain an area.

**Can she lead a group now?** Her ladder role is sufficient. WG Lead (working group lead) and IG Facilitator (interest group facilitator) call for Member status, and Maintainer status is not needed. She still has to meet the requirements and sponsorship set for WG Lead itself. Once she holds the role, the work counts toward her advancement to Maintainer.

**Can she nominate herself for Maintainer?** Yes, after the minimum of 6 months as a Member. Candidates may self-nominate or be nominated by a sponsor. Self-nominating leaves the sponsorship requirement in place, so Priya finds one sponsor, who must be a Maintainer or a Core Maintainer. The sponsor does not settle the outcome, because the Core Maintainers approve new Maintainers.

**What about Core Maintainer?** One sponsor is not enough for that role. A majority of Core Maintainers nominate the candidate and Lead Maintainers approve. Lead Maintainers may also appoint someone directly.

**What if she takes a long break?** The answer depends on her role at the time:

| Role | No contributions for | Possible result | On return |
| - | - | - | - |
| Member | 3 months | Emeritus status | Simplified re-familiarization |
| Maintainer | 6 months | Emeritus status after Core Maintainer review, with merge rights revoked | Security and governance onboarding again |

Emeritus status keeps her recognition and ends her duties and privileges.